Anthropic's dcf-model skill, found in the model-builder plugin of its financial-services repository, pairs data retrieval with a five-item validation checklist for discounted cash flow models. Claude verifies whether the company has net debt or net cash, which the skill calls "critical for valuation." It confirms diluted shares outstanding and looks for recent buybacks or issuances. It also validates that historical margins are consistent with the business model, cross-checks revenue growth rates against industry benchmarks, and verifies that the tax rate is reasonable, which the skill puts at typically 21-28%.